**Q: Do I have to write all the questions for a Claude survey myself?**

No. A new survey starts with four default questions, and you can add or remove questions before it goes live:

- The most valuable thing the user did with Claude recently, and how they could tell the outcome beat what they'd have had without it (text)
- What, if anything, Claude changed about how long that work took (multi-select)
- One way of using Claude that a teammate should copy, described so they could start tomorrow (text)
- What would break or slow down first if the team lost access to Claude tomorrow (text)

Surveys are in beta for Claude Enterprise plans. Organizations using customer-managed encryption keys (CMEK) are excluded during the beta.